**Step 10 of supplier-quote-request: response tracking**

Step 10 of the supplier-quote-request skill (Claude for Manufacturing plugin) follows each supplier through the bidding period. It records the due date, whether the request was sent according to the buyer, whether the supplier responded, and a computed count of days past due. These entries live in the `## Sourcing events` block on the Open work page, or are printed and marked not saved. A supplier who stays quiet is logged as `no response` and never as `declined`. The event remains open until the buyer closes it or decides, and chase drafts reveal nothing about other bids.